An alert should fire for a chemistry homework helper only when a student got no answer from any of its configured models. The on-call engineer wonders how that outcome differs from one where a backup stepped in successfully.

With server-side fallback on Claude Platform (beta, header `server-side-fallback-2026-07-01`), the two responses look alike. If a fallback model answers, `content` holds one `fallback` block for each model that declined. `usage.iterations` lists a `message` entry for each of those models and then a `fallback_message` entry.

If every model declines, `content` holds one `fallback` block for each handover and the iterations follow the same pattern. The difference is that `stop_reason` is `refusal`, so the alert should test that field.

Counting iteration entries is an unreliable way to count models, since an attempt that runs server tools has more than one entry.